A message larger than 16 MiB goes unparsed and closes the connection: the other MCP transports in Claude Code already had this limit, and version 2.1.295 extended it to WebSocket (`ws`) MCP servers. Another number moved in that release, from 2,048 characters up to 16,384. It is the cutoff for the MCP tool descriptions that the model loads through tool search.